Two different 400 errors appear overnight in a veterinary clinic's assistant, which combines web search with an appointment function. Both are `invalid_request_error` responses from the Claude API, on requests that follow a `tool_use` response in which the search, a server tool run by the API, was still waiting.

The first message includes ``but no `web_search` tool was provided``. That request's `tools` array no longer defined the waiting tool, so the fix is to send the same array as before. The second includes ``was found without a corresponding `web_search_tool_result` block``. There, text or other content came after the `tool_result` blocks, and it must be removed. With programmatic tool calling, that second mistake produces `only tool_result blocks are allowed` instead. These messages are for web search, and the names in them differ for other server tools.